# Questions and answers: running the Linked billing refresh sample in production

Linked billing, part of the Claude Platform OAuth beta, issues each linked customer an access token and, with offline access approved, a refresh token. Anthropic's Python function `refresh_connection()` renews them. Before sending, it saves a hold, a flag that blocks any further send of the refresh token.

**We run three replicas. Is the built-in lock enough?**
No. The function takes a `threading.Lock` for each connection from `defaultdict(threading.Lock)`, and that lock doesn't reach other processes. Provide one that all replicas share, covering the same span: from loading the stored tokens until the new ones are saved.

**Who waits after a `429`?**
Your code does. When the first request gets a `429`, a `503` refusal, or a `4xx` other than `invalid_grant`, the refresh token stays usable. A `503` refusal has a `retry-after` header and `"type": "error"` at the top level of the body. The function saves the original tokens to clear the hold, and `response.raise_for_status()` raises `httpx2.HTTPStatusError`. After a `429` or a `503` refusal, wait at least as long as `retry-after` says and then send again. Back off if a `429` lacks the header. For other `4xx` errors, fix the cause first.

**Does a network failure always leave the customer on hold?**
It depends on whether the token went out. `httpx2.ConnectError` or `httpx2.ConnectTimeout` on the first request means that it never left the process, so the function restores the original record and re-raises. You can send it later. Every other `httpx2.TransportError` is handled as a lost refresh that might have taken effect.

**What else is left to us?**
After a lost refresh, pause the refreshes of your other customers on every replica. Refresh one customer, and resume the rest only when that refresh returns new tokens.